The Claude Rearview Roadmap Review webinar for November 2026 came with a stated rationale from Anthropic. Its event page says that Claude ships across chat, Cowork, Claude Code and the Claude Platform every month. Anthropic argued that an organization's rollout plan depends on knowing what has changed and what matters the most, and that release notes cannot tell the organization which of those changes matter for it.